After onboarding a furniture retailer, a product-description tool stores `approved = true` in its own database and never looks again. The developer treats the answer as final.

With Enterprise Frontier Safeguards (EFS), it isn't. Anthropic can withdraw a customer's approval and then refuse that customer's requests in a workspace that has EFS on. With only the cached flag, the first sign would be failing calls to the Claude API. A scheduled job finds the change sooner: retrieve each customer's user profile and read `programs.efs` (`Programs.Efs` in C# and Go). If its status is `rejected`, the retailer's traffic moves off EFS.

Status change events allow an earlier check, yet some changes produce no event. The scheduled read stays in place even after the tool subscribes to them.